**Is `anthropic-sdk-csharp` the package ID?**

*Found Anthropic's C# repo on GitHub and assumed I'd install it under the same name. My teammate says no.*

Your teammate is right, because the two names differ. On GitHub, the Anthropic C# SDK lives in the repository `anthropics/anthropic-sdk-csharp` (https://github.com/anthropics/anthropic-sdk-csharp). On NuGet, the package is called just `Anthropic` (https://www.nuget.org/packages/Anthropic), and that is the name you install:

```bash
dotnet add package Anthropic
```

The library requires .NET Standard 2.0 or later. Check the version number you end up with: `Anthropic` is the official SDK for the Claude API as of version 10+, whereas versions 3.X and below were the tryAGI community-built SDK, now published as `tryAGI.Anthropic`.